A litigation paralegal asks two things before relying on a first-pass memo about a possible copy of a client's invention: can it point to real decisions and earlier inventions, and will it say who wins a close call? The `infringement-triage` skill in the ip-legal plugin of Anthropic's claude-for-legal repository addresses both through the practice profile at `~/.claude/plugins/config/claude-for-legal/ip-legal/CLAUDE.md`.

On citations, the skill tells Claude to check `## Available integrations`. It names two integrations, CourtListener and Solve Intelligence, and says each affects whether the triage can cite case law, prior rulings or prior art. The paralegal should look under that heading to see what is available.

On close calls, Claude reads `## Decision posture on subjective legal calls`, and the skill states that it "never concludes on a subjective threshold." Uncertain points are flagged, and the attorney decides.